**Running every part of a plugin on your own machine**

A developer may want all of a plugin's contents active, with its MCP servers, hooks, and sub-agents working alongside its skills. Claude chat does not provide this, since hooks, sub-agents, and local MCP servers are inactive there. Claude Code, used in the terminal, does: the whole plugin package executes on the user's own computer.